**Q: If I set `always_deny` on an in-process MCP tool, nothing in the session can ever run it without me, correct?**

That's not quite so. In the TypeScript Agent SDK, the `permission_policy` field of an `McpServerToolPolicy` entry governs the calls that Claude makes: `always_ask` requires approval for them and `always_deny` blocks them. Mods, which come with plugins that you load, are an exception. Under either value, a mod's own call to the tool can run without your application's approval. Take that into account when a session loads plugins containing mods alongside a tool you restricted. The policy list is available with Agent SDK v0.3.301 or later and Claude Code v2.1.301 or later.